**Q: If I leave `action` out of a hookify rule, it only warns and the operation still goes through. Have I got that right?**

That's correct. In Anthropic's hookify plugin, the `action` field of a rule takes one of two values, and `warn` is the default. A `warn` rule shows the warning but allows the operation. A `block` rule prevents the operation from executing (PreToolUse) or stops the session (Stop events).

The hookify README advises setting `action: block` for dangerous operations, and setting `action: warn`, or omitting the field, for informational warnings. A rule intended to keep a command such as `rm -rf` from running therefore needs `action: block` written in its frontmatter.